# Self-test: predict which Skill files Claude reads

These questions cover Agent Skills, which are directories of instructions and resources that Claude loads in stages. Assume a supported model such as `claude-sonnet-4-6` and a custom Skill named `pdf-processing` that contains `SKILL.md` and a form-filling guide, `FORMS.md`.

**1. Before any user message, what does the context window hold about `pdf-processing`?**
Only its name and description. Every available Skill contributes a short snippet that is appended to the agent's system prompt.

**2. The user writes, "Extract the text from this PDF and summarize it." What is the first call?**

```
bash: cat pdf-processing/SKILL.md
```

Reading that file through a Bash tool call is what "triggering" a Skill means. The file's contents come back as the tool result, and Claude follows those instructions to finish the job.

**3. Is `FORMS.md` loaded for that request?**
No. Extraction involves no form filling, so the file stays unread.

**4. A different agent has the `pdf` Skill and receives "Fill out this PDF based on what you know about me." Which reads follow?**

```
cat /mnt/skills/pdf/SKILL.md
cat /mnt/skills/pdf/forms.md
```

The second read happens because `SKILL.md` refers to `forms.md` and this task concerns a form.

**5. Is `pdf-processing` one of the pre-built Skills on the Claude API?**
It is not. The pre-built Skills have the `skill_id` values `pptx`, `xlsx`, `docx` and `pdf`. The custom `pdf-processing` Skill is separate from the pre-built `pdf` Skill, despite the similar name.